**`--trust-plugin` in `claude plugin eval`**

`--trust-plugin` makes Claude Code's `claude plugin eval` command skip the first-run trust prompt. The flag is off by default and is intended only for a plugin whose code and eval suite you would run yourself. CI jobs should pass it. Without the flag, a job whose checkout directory Claude Code doesn't already trust needs the prompt, and a run that has no way to ask is refused with exit code 1. Plugin evals require Claude Code v2.1.269 or later.